Moving an agent from one Claude Managed Agents (beta) environment to another can change what its web tools may reach. Leaving an environment with `limited` networking for a self-hosted one, or for one with `unrestricted` networking, removes the environment's limit on `web_search` and `web_fetch`, since neither of those setups constrains them. Going the opposite way brings both tools under a host list. That list is `allowed_hosts`, and it governs the two web tools when networking is `limited`.